Seven entries come back where a bakery franchise's Go sync tool created only five. The tool mirrors the keys that Claude uses from Slack, and its author is about to treat the two strangers as a bug and overwrite them.

They are probably legitimate. Listing a Claude Tag Bundle's credentials through the Claude Tag API (beta, Claude Enterprise organizations only) returns more than what the API added: credentials that people set up elsewhere, such as in claude.ai, appear too.

Before changing anything, the tool should check the read-only flag. It's `ReadOnly` in Go and C#, `readOnly` in Java and PHP, and `read_only` in the JSON response. When it's `true`, as for a credential of a type that the API can't add, the API can neither update nor delete that entry. The tool should skip it, and a person can delete it in claude.ai if it's unwanted.